Priya leads a small team that has built a contract-review agent, and finance wants the bill lowered. Nobody can say what one review costs today or how often the agent gets it right.

On the Claude API, the first step is a measured baseline: get the agent working on a capable model, build an eval (a fixed set of test cases with known answers), and record accuracy and cost. The Claude Cookbook notebook "Cost Optimization on the Claude API" (published August 9, 2026, Python SDK) did this for an insurance-claims agent. In its saved run, Opus at high effort with no prompt caching, labeled "cold", passed 10/10 claims in 36 requests at $0.2906 per task, or $2,906 per 10,000 tasks. That figure came from a single trial, and agent loops are nondeterministic, so Priya needs her own numbers. Each later change is then compared against them.